**Choosing the SSH client on Windows PCs**

Firmware engineers at a hardware company already connect to their servers with the `ssh.exe` that comes with Git for Windows. Their administrator, who runs a third-party deployment of Claude Desktop, wants the app to use that same program.

The key for this is `sshClientPath`, which is in beta. Claude Desktop v3.6556.1 (2026-10-22) changed it on Windows to accept Git for Windows' `ssh.exe` or another OpenSSH 8.5 or newer located under Program Files.

Two conditions apply. The key must be set by device management, or by the bootstrap server that device management names. That same origin must also set `sshTransport` to `system-openssh`. Before rolling it out, the administrator checks where the client is installed and, for another OpenSSH, that it is 8.5 or newer.